Claude Consumption Units are the billing unit for Claude in Microsoft Foundry, the offering that serves Anthropic's Claude models through Azure-native endpoints. Charges in these units are paid through the Azure Marketplace. Cost management takes place in the customer's own Azure subscription, so that subscription is where a team handles its spending on Claude usage in Foundry.